**Why a Ruby tool loop has its own method for compaction**

A tool runner sends many requests in a loop, so a setting that summarizes the conversation would trigger a fresh compaction on each of them. For that reason, the Anthropic Ruby SDK's beta tool runner doesn't allow the `compaction` param to be set on it. Compaction is requested by method call, with `betas: ["compact-2026-09-04"]` passed to the runner, and the method is `#compact_before_next_turn`.

```ruby
runner.each_message do |message|
  runner.compact_before_next_turn if message.usage.input_tokens > 100_000
end
```